**Not all our customers look alike: some already have profiles, some buy raw API access, one resells Claude. Same EFS onboarding for everyone?**

Each of those needs an adjustment to the user profile, which is what identifies an end customer to Anthropic when you offer Enterprise Frontier Safeguards (EFS) on Amazon Bedrock.

- **Existing profile that they keep:** skip creating a new one and mark the current profile as eligible.
- **Buying API access from your platform:** set the access type on their profile to `passthrough`.
- **Serving Claude to customers of their own:** use two user profiles, since EFS applies only to that end customer's internal use.